**`/metrics-review` and the `metrics-tracking` skill**

`/metrics-review` is the command in Anthropic's Product Management plugin for reviewing and analyzing product metrics. It identifies trends, compares the metrics against targets, and surfaces actionable insights. The plugin's `metrics-tracking` skill covers four related topics: the product metrics hierarchy, goal setting with OKRs (objectives and key results), dashboard design, and review cadences.